**Databases, File Storage and Email in Ample Computer: A Comparison**

Ample Computer is a Claude marketplace plugin for website and app hosting that Claude runs for the user. Beyond hosting the app itself, its listing describes three supporting services, each with its own family of tools.

| | Databases | File storage | Email |
|---|---|---|---|
| What Claude does | Creates a database and connects it to the app | Creates storage buckets and shares files with a public link | Sends email from the app's own address |
| Specifics | Postgres, MySQL, Redis or MongoDB | Images, uploads and other files | An address such as hello@yourapp.ample.run |
| Plan condition in the listing | None noted | None noted | Paid plans |

The database family has four tools: `ample_database_create`, `ample_database_delete`, `ample_database_get` and `ample_database_list`.

A storage bucket is a container for an app's files, and seven tools cover buckets: `ample_bucket_create`, `ample_bucket_credentials`, `ample_bucket_delete`, `ample_bucket_get`, `ample_bucket_list`, `ample_bucket_publish` and `ample_bucket_put`.

Email also has seven tools: `ample_email_disable`, `ample_email_enable`, `ample_email_get`, `ample_email_preview`, `ample_email_send`, `ample_email_status` and `ample_email_template`. Of the three services, email is the one that the listing marks as a feature for paid plans.

The plugin page attaches a warning that applies to all of these tools. Users should only use plugins from developers they trust, because Anthropic does not control which tools developers make available and cannot verify that they will work as intended or that they won't change.